Omega Point's connector for Claude accepts questions written in plain language. The company, which runs an investment intelligence platform for hedge funds, asset managers and allocators, says that Claude then "returns deterministic answers that tie out to the platform," meaning answers that agree with what the Omega Point platform itself shows. This is Omega Point's own claim, made in its Claude marketplace listing.